**Troubleshooting: `spend limit reached` from a Claude apps gateway**

**Symptom.** Requests to `/v1/messages` through a Claude apps gateway fail with status `429`, error type `billing_error`, and the header `x-should-retry: false`.

**Cause.** The developer is over at least one spend cap, a daily, weekly, or monthly ceiling that an administrator set on the gateway.

**Reading the message.** For a cap above `"0"`, the text gives the UTC date on which the cap resets, followed by `admin.blocked_message` if the operator set one:

```text
spend limit reached · resets Dec 1 · request an increase at https://go.example.com/claude-limits
```

If several caps are exceeded together, the message describes the one that resets last. The `retry-after` header holds the number of seconds until that cap's period ends. A `"0"` cap produces a message with no date.

**If the wording differs.** Older gateway servers phrased the message in other ways. Before v2.1.319 it named the period and the reset time, as in `spend limit reached (daily; resets 2026-08-08 00:00 UTC)`. Before v2.1.225 it was only `spend limit reached`, with no period, no reset time, and no `retry-after` header.

**Resolution.** An administrator can raise the cap. Otherwise, a cap above $0 clears when it resets. All resets happen at 00:00 UTC; weekly caps reset on Monday and monthly caps on the first of the month. Waiting does not help with a `"0"` cap, because a reset does not lift it.